For bubble letters that will go to a cutting machine, the format on offer is SVG. When the letters are to be printed, they come as a PDF, and a single sign is available as a picture. These three outputs, described as "a PDF to print, a picture of a single sign and an SVG for cutting machines", come from the Claude marketplace plugin Bubble Letter Generator.